**Is listing skills on the agent definition the only route in Claude Managed Agents? Ours already live in GitHub next to the code, and I'd rather not keep a second copy.**

There are two routes in Claude Managed Agents (beta). The first is the one you describe: attach skills through the agent's `skills` array, named `Skills` in the C# and Go SDKs. The second is to mount a GitHub repository on the session and have the skills loaded from it, with no upload and no array entry. Repository skills are agent instructions, so mount only repositories you trust. Repository discovery runs in cloud sandboxes; self-hosted sandboxes don't support GitHub repository resources.

Amazon Bedrock works differently. Agents there get skills from folders, and neither the Skills API nor a GitHub repository is involved.